A language-learning app keeps separate Claude API workspaces for staging and production. After a deployment, production conversations are throttled sooner than expected, and the developer suspects a server picked up the staging credential. Comparing secrets across machines by eye is slow.

The response itself settles the question. The `anthropic-workspace-id` response header carries the ID of the workspace that the API key or access token resolved to, which is the workspace the request counted against.

She logs that header on each production call and compares it with the production workspace's ID. A staging ID would confirm the mix-up and could explain the throttling, since an organization can set lower rate limits on individual workspaces. Logging it beside `anthropic-ratelimit-tokens-remaining`, which reflects the most restrictive limit currently in effect, ties each reading to a workspace.